**Non-English commas in `disallowedTools`**

*Q: I type with a Chinese keyboard layout most of the day, and I just noticed that my `disallowedTools` list in Claude Code has a full-width comma between the tool names. Do I have to go back and replace it with an English comma?*

A: Not on a current enough version. `disallowedTools` is a list of the tools that Claude isn't allowed to use, and Claude Code 2.1.359 (January 5, 2027) added support for Chinese, Japanese and Arabic commas in those lists. A list such as this one names both tools:

```text
Write，Edit
```

Since the support arrived in 2.1.359, run `claude --version` to check what you have installed before relying on those commas as separators.